**Keeping our agent's name while crediting Claude**

*Our assistant has been called Marlow for two years, and we just rebuilt it on Claude Managed Agents. Customers know the name, so we'd hate to drop it. Is there an approved way to keep Marlow and still say it runs on Claude?*

Yes: call it "Marlow Powered by Claude". Anthropic's branding guidelines for partners integrating Claude Managed Agents (in beta) allow the pattern "{YourAgentName} Powered by Claude" when you have an existing agent name, and you substitute your name for the placeholder. This fits the expectation that your product maintains its own branding and doesn't appear to be an Anthropic product. Since Claude branding is optional for these integrations, you could also keep plain "Marlow" and leave Claude unmentioned.